**Recognizing the `vlt_` prefix**

An identifier that begins with `vlt_`, such as `vlt_011CZkZDLs7fYzm1hXNPeRjv`, has the form used for vaults in the Managed Agents beta of the Claude API. Vaults hold credentials for agents to use in sessions, and each one has its own unique identifier of this kind. The value is found in the `id` field of the `BetaManagedAgentsVault` object returned by `POST /v1/vaults`.